The Radiant Data Hub is a program of Pacific Community Ventures (PCV), one of those overseen by Chief Data Officer Sachi Shenoy. Its mission is to augment the data and AI capabilities of other mission-driven investors. Shenoy said in June 2026 that the focus is on peer community development financial institutions (CDFIs), though PCV is open to working with others who do similar, mission-aligned work.